# Code review: an MCP server's handling of request `_meta`

This plain JavaScript excerpt comes from a Model Context Protocol (MCP) server on the HTTP transport, targeting protocol version 2026-07-28. It reads `_meta`, the metadata object in a request's params.

```js
let lastCapabilities = {};

function inspect(meta) {
  const version = meta["io.modelcontextprotocol/protocolVersion"];
  const caps =
    meta["io.modelcontextprotocol/clientCapabilities"] ?? lastCapabilities;
  lastCapabilities = caps;
  const trusted =
    meta["io.modelcontextprotocol/clientInfo"]?.name === "ExampleClient";
  const level = meta["io.modelcontextprotocol/logLevel"] ?? "info";
  return { version, caps, trusted, level };
}
```

**The version is read but never checked.** On HTTP, the required protocol version key MUST match the `MCP-Protocol-Version` header, and the server MUST return `400 Bad Request` when the two differ. A version that the server does not support calls for an `UnsupportedProtocolVersionError`.

**Remove `lastCapabilities`.** Servers MUST NOT infer capabilities from prior requests. The capabilities key is required and describes one specific request, because declaration happens per request and no longer once at initialization. A value of `{}` means no optional capabilities are supported.

**Delete the `trusted` flag.** The client reports `clientInfo` about itself and the protocol does not verify it. It exists for display, logging and debugging, so servers SHOULD NOT change behavior because of it or rely on it for security decisions. The optional chaining is right: clients SHOULD send this `Implementation` object, which requires `name` and `version`, on every request, but they can be configured not to.

**Drop the `"info"` default.** If the request has no log level, the server MUST NOT emit `notifications/message` for it, since a client opts in only by setting a level explicitly. The key replaces the `logging/setLevel` RPC. It is itself deprecated as of 2026-07-28 (SEP-2577) and stays in the specification for at least twelve months.